**Signing in to Claude in Chrome for Claude Desktop on 3P**

Claude in Chrome, Anthropic's extension for Google Chrome and Microsoft Edge, needs a sign-in from each user before Claude Desktop on third-party (3P) can use it. The account must be the same work account that the user has in Claude Desktop. After that, Claude Desktop connects to the extension automatically, and Claude can use that browser in the user's tasks and Code sessions. The work-account sign-in is used only by organizations managed from the Enterprise Admin Console.